# Design note: actions that Claude Code 2.1.285 narrowed by context

Four changes in Claude Code 2.1.285 (September 29, 2026) share a shape: an action remained available, but not from every place or at every moment.

**Two switches became easier to turn off than on.**

- *Auto-memory.* In a background session, or in a session launched by one of Claude Code's own tools, `/memory` stopped being able to enable Auto-memory. Those sessions can still disable it.
- *Claude in Chrome.* Typing `/config chrome=true` formerly enabled Claude in Chrome by default. After the release it points you to the /config panel instead. The opposite command kept its effect:

```
/config chrome=true    points you to the /config panel
/config chrome=false   turns it off when it was on
```

**One command depends on the client.** The `/claude-api` command was removed from what Remote Control clients can run.

**One tool depends on timing.** WebFetch is Claude Code's tool for fetching web content. If the organization policy could not be loaded at startup, the tool is withheld until the policy does load. The rule covers Team and Enterprise sessions, and also any session whose sign-in plan Claude Code is unable to determine.

| Action | Restricted when |
|---|---|
| Enable Auto-memory | Background session or tool-started session |
| Enable Claude in Chrome by default | Attempted with `/config chrome=true` |
| Run `/claude-api` | Sent from a Remote Control client |
| Use WebFetch | Policy failed to load at startup and is still pending, on the sessions named above |